Lena writes tooling for a small print shop. Her reminder script sends the mail but keeps no record of which message went out, and the owner gets no confirmation.

She can model it on the payment reminder action template in the email-agent demo of the claude-agent-sdk-demos repository. An action template is a TypeScript handler behind a one-click chat button, and it receives a `context` object with email and notification methods. The handler sends the mail, notifies the user and returns the message ID as structured data:

```typescript
const result = await context.sendEmail({
  to: acmeEmail,
  subject: `Payment Reminder: Invoice ${invoiceNumber} - ${daysPastDue} Days Past Due`,
  body
});

context.notify(`Payment reminder sent to ACME Corp for ${invoiceNumber}`, {
  type: "success",
  priority: "normal"
});

return {
  success: true,
  message: `Payment reminder sent to ACME Corp for ${invoiceNumber}`,
  data: { messageId: result.messageId, invoiceNumber }
};
```

Here `acmeEmail` holds accounts.payable@acmecorp.com.